A network administrator is asked to expose a new service to the internet. Before opening the port, she wants to know how many endpoints it has, what it does with oversized or forged requests, and whether it can spawn duplicate containers.

In the anthropics/claude-quickstarts Daytona demo, that service is `daytona_webhook.py`, and it has one route, `POST /`. A request passes a 1 MiB body cap and a signature check before the SDK poller drains the self-hosted environment's work queue, the list of sessions waiting to run.

While draining, the app skips any work item whose environment or ID shape is wrong. For duplicates, it relies on labels: a started Daytona sandbox labelled with the session ID is reused instead of a new one being created.